**Does the user have to type the exact argument value for a tool call?**

*I believed I'd need to pull the city out of the user's message myself before any tool could use it.*

Claude supplies the arguments. When it calls a tool through the Messages API, it returns a `tool_use` block in which `name` identifies the tool and `input` is an object holding the arguments for it. Anthropic's example with `claude-opus-5-6` shows a value that isn't in the question at all: the user asks "What should I pack for Lands End today?" and the model makes this call:

```json
{
  "type": "tool_use",
  "id": "toolu_01T1x1fJ34qAmk2tNTrN7Up6",
  "name": "get_weather",
  "input": { "city": "San Francisco" }
}
```

Your code takes `city` from `input` when it runs `get_weather`.